**Which model should replace Claude Opus 4.8 if fast mode is the main reason we picked it?**

Claude Opus 5.5. On October 30, 2026, Anthropic deprecated fast mode for Claude Opus 4.8 and named Claude Opus 5.5 as the model to migrate to for teams that wanted to continue using fast mode. Fast mode is the option that a request turns on with `speed: "fast"`.

The deprecation came with a deadline. Removal was set for November 30, 2026, and the notice said that requests to `claude-opus-4-8` with `speed: "fast"` would return an error after removal. Find every call that pairs that model ID with that setting and point it at Claude Opus 5.5.